`aggregating-view-data` is one of the skills in the Pigment plugin for Claude, and it is labelled an execution skill. Its use cases include a Pigment View that needs totals or subtotals, and a value that must roll up with something other than Sum. The alternatives to Sum that it names are average, min, max, count and last.